# The Sonnet line and its distance from Claude Sonnet 5.6

The older the Sonnet model an application starts from, the more of its Messages API request settings Claude Sonnet 5.6 rejects. Four terms describe those settings. *Forced tool use* means a tool choice of `any` or `tool`. *Sampling parameters* are `temperature`, `top_p` and `top_k`. *Prefill* ends `messages` with an assistant turn that is already started. An *edit to earlier turns* changes content that comes before a thinking block being sent back.

| Starting model | Thinking on Claude Sonnet 5.6 | Main sources of errors | Price per token |
| --- | --- | --- | --- |
| Claude Sonnet 5.5 | Can't be disabled | Edits to earlier turns (by default) | Same |
| Claude Sonnet 5 | Can't be disabled | Forced tool use, edits to earlier turns | Same for input and output |
| Claude Sonnet 4.6 | Always on | Thinking budgets, sampling parameters, forced tool use | Lower |
| Claude Sonnet 4.5 or Claude Sonnet 4 | Always on | Thinking budgets, sampling parameters, prefill, forced tool use | Lower |

"Always on" includes requests that never ask for thinking.

Two changes don't fit the table. Developers who come from Claude Sonnet 5.5 or Claude Sonnet 5 see the default effort, the setting that controls how much the model thinks, fall from `high` to `medium`. Developers who come from Claude Sonnet 4.6, 4.5 or 4 pay less per token, yet identical text produces about 30 percent more tokens.

Sonnet models older than Claude Sonnet 4, such as Claude Sonnet 3.7, follow the Claude Sonnet 4 steps.